**Where do I learn the API if I only have a self-hosted server?**

*I'm new to Claude Managed Agents and my company hosts its own server. The tutorials I find are for Anthropic's hosted service. Should I ignore them?*

Use them. A self-hosted server has the same API, and the hosted guides explain its core concepts with examples for each feature. How you run an example depends on its type:

- **SDK and `ant` CLI examples** call your server when you run them in a terminal where `ANTHROPIC_BASE_URL` holds its address and `ANTHROPIC_API_KEY` holds your server API key.
- **cURL examples** name `https://api.anthropic.com`, so swap that address for `$ANTHROPIC_BASE_URL` before running one.

Some features need a server setting or a changed example first. Web tools have to be turned on, for instance, and MCP server hosts have to be allowlisted.